Lena is designing the join flow for a language school's macOS app built on the Zoom Video SDK. She needs to know how the app identifies which class session a student enters and what name appears for that student.

Two runtime values handle this, according to the macOS Video SDK reference in the partner-built Zoom plugin from the GitHub repository anthropics/knowledge-work-plugins. `VIDEO_SDK_SESSION_NAME` is the session/topic identifier, and it is generated by the app's own workflow. `VIDEO_SDK_USER_NAME` is the display name in the session, and it is taken from the application's user profile.

Both are marked "Runtime" rather than "Yes" in the Required column, and neither is listed as coming from the Zoom Marketplace. In Lena's app, the class workflow produces `VIDEO_SDK_SESSION_NAME`, and the student's profile supplies `VIDEO_SDK_USER_NAME`.